**Decision Guide: Which Questions Does `/client-intake` Use?**

This guide is for clinics that run Claude for Law School Clinics, a plugin in Anthropic's claude-for-legal GitHub repository. Two things determine the questions that its `/client-intake` skill works from: what the supervising professor supplied, and the practice area of the matter.

**1. Did the professor provide an intake form at cold-start?**

Cold-start is the plugin's initial setup.

- If the professor provided one or more intake forms, those forms populate the practice-area intake templates, the files that hold the questions for each area.
- If the professor provided none, `/client-intake` falls back on default question sets, found in Step 2 of `client-intake/SKILL.md`.

**2. Which practice area does the matter belong to?**

The README for the templates names four files, each matching an area: `immigration.md`, `housing.md`, `family.md` and `consumer.md`. Housing and consumer matters illustrate how the choice of file changes the interview.

- A housing matter calls for `housing.md`. That template addresses the type of housing, what happened, the lease and payment, habitability, and the timeline.
- A consumer matter calls for `consumer.md`. Its subjects are the type of debt, who is contacting the client, documentation, whether anything has been filed against the client, and the timeline.

Payment appears alongside the lease in the housing list, whereas debt type opens the consumer list. Both lists have five topics, and both end with the timeline.